`budget.limit.max_list_cost.currency` is a read-only String in the `anthropic_beta_deployment` data source of the Anthropic Terraform provider (public beta). It holds an uppercase ISO-4217 currency code for the session spend ceiling of a Claude Managed Agents deployment. `USD` is the only currency currently supported. The accepted set is closed, and it grows only when a new currency is priced.

```hcl
output "budget_currency" {
  value = data.anthropic_beta_deployment.example.budget.limit.max_list_cost.currency
}
```